**I'd rather not hand-write the code that checks our customers for ZDR eligibility. Is there a shortcut?**

Claude Code can write it. Run `claude update` first. Then open Claude Code in the repository that builds your Claude requests and run this prompt:

```text
/claude-api customer-zdr-eligibility
```

It writes the code for checking which end customers (your own customers) are eligible for zero data retention (ZDR). The prompt doesn't work when Claude Code runs through a cloud platform or a Claude apps gateway, or when telemetry is off. Keep the data out of the session too: don't paste end-customer names or Anthropic's eligibility list into Claude Code.